# Does a Question Fit the Supersurf Plugin? A Decision Guide

The Supersurf plugin for Claude, made by system operator and listed in the Claude marketplace under Travel and Trips, deals with where and when to surf. Its subject matter is forecasts, tides, spots and surf schools. One of its two parts, `supersurf-forecast`, comes with a description of what it answers and when it should be used. The checks below follow that description.

**Is the person asking where to surf?** That is a stated use. Choosing a place to surf is one of the questions `supersurf-forecast` is written for.

**Is the person asking when to surf?** Timing is covered too. The component is meant for "where or when" questions alike.

**Is the question about how the waves or wind look at a spot?** This is another case named for using `supersurf-forecast`.

**Does the person want a spot's forecast, its tides or lessons nearby?** The component directs Claude to answer with a spot's forecast and tides, and with the surf schools near that spot.

**Where should the answer come from?** The instruction is to answer from Supersurf's forecasts.

The other part of the plugin is the Supersurf connector, which connects to `mcp.supersurf.app`. Together, that connector and `supersurf-forecast` make up everything shown under "What's included" for the plugin.